Players occasionally get an empty bubble from a game studio's support bot. The developer grabs whichever piece of Claude's response comes first and falls back to a blank string when it has nothing readable.

A Claude Messages API response carries a `content` list of blocks, each with a `type`. The approach in Anthropic's customer support agent guide, written with the Anthropic Python SDK and `claude-opus-5-6`, selects by type instead of position:

```python
text_block = next(
    (block for block in response.content if block.type == "text"), None
)
if text_block is None:
    raise Exception("An error occurred: Unexpected response type")
reply = text_block.text
```

`next` returns the first block whose `type` is `"text"`, or `None` if there is none, and `.text` holds the reply. A missing text block raises an "Unexpected response type" exception instead of producing an empty message. The guide's chatbot runs this search on ordinary replies after ruling out a `tool_use` block, and on the follow-up response to a tool result.